`items.amount`, in the `anthropic_beta_effective_spend_limits` data source of the public beta Anthropic Terraform provider, is a row's effective limit. It is a non-negative integer decimal string in the minor unit of the row's `currency`, which means cents for USD. A value of `null` means that no limit applies for that row's `period`. Each period resolves independently, so another period may still cap the same member.

```hcl
data "anthropic_beta_effective_spend_limits" "all" {}

output "rows_without_limit" {
  value = [for row in data.anthropic_beta_effective_spend_limits.all.items : row if row.amount == null]
}
```